**Q: The docs say every Claude model on Bedrock takes `eager_input_streaming`. So I can skip testing it on our Sonnet 4.5 deployment, right?**

Test it. `eager_input_streaming` is the field for fine-grained tool streaming, a feature that is GA on the Claude API, Claude Platform on AWS, Amazon Bedrock, Vertex AI and Microsoft Foundry. You read the docs correctly: they list the field for all Bedrock models. Older Bedrock deployments have nonetheless returned a 400 when it was sent, specifically Claude Opus 4.5 and 4.6, Claude Sonnet 4.0 and 4.5, and Claude Haiku 4.5.

Your Sonnet 4.5 deployment is in that group. Send a trial request with the field before rollout, and if a 400 comes back, omit `eager_input_streaming` for that deployment.